**`workspace:developer` and the Linked billing user profile calls**

`workspace:developer` is the scope that a Workload Identity Federation rule must grant for an app's operator service account to check or unlink customers in Linked billing. It's the default scope for that rule. If the rule doesn't grant it, both `GET /v1/user_profiles/{id}` (the status check) and `POST /v1/user_profiles/{id}/unlink` (the unlink endpoint) return `401`. They return the same code when the credential is missing or invalid. These calls belong to Claude Platform OAuth, a Beta Service whose behavior can change.